**Stop procedure for an `EnvironmentWorker` with memory stores**

`EnvironmentWorker`, the SDK worker (Python, TypeScript, Go) for self-hosted Claude Managed Agents, has a recommended stop sequence when memory stores are attached. Wire SIGTERM to cancellation in the application, send SIGTERM, and wait 30 s or more before any hard kill. Killing the process bypasses teardown altogether. Memory edits that hadn't synced yet are lost, and the store's directory stays behind under `/mnt/memory/`. Someone has to remove that directory before the next session attaching the same store, because the worker refuses a work item whose path is occupied.